**Which GitLab variables do I set for Claude Code on Bedrock? An access key and secret, I assume?**

You don't store static keys. Claude Code GitLab CI/CD (beta) on Amazon Bedrock assumes an IAM role via OIDC, and it requires two GitLab CI/CD variables:

- `AWS_ROLE_TO_ASSUME`: the ARN of the IAM role for Amazon Bedrock access.
- `AWS_REGION`: the Amazon Bedrock region, for example `us-west-2`.

In the Bedrock example job, the access key ID, secret access key and session token are temporary credentials obtained at runtime, when the job exchanges its GitLab OIDC token for them. The role named in `AWS_ROLE_TO_ASSUME` needs Amazon Bedrock permissions and a trust policy restricted to your GitLab project and refs.